An online course platform is adding discussion threads under each lesson. The developer assigned to keep them clean opens an editor to write a prompt for Claude and realizes that nobody has defined what "inappropriate" means for this product.

Examples come first in content moderation with Claude. Before developing the solution, the developer creates examples of content that should be flagged and content that should not. The set needs edge cases and challenging scenarios that might be difficult for a moderation system, such as a harmless figure of speech that sounds violent or a threat that uses no violent words. Afterward, the developer reviews the examples and draws from them a well-defined list of moderation categories.

For instance, "I hate Mondays." could sit among the allowed comments, while "Congratulations! You have won a $1,000 gift card. Click here to claim your prize!" sits among the disallowed ones.